Reviewing usage, a startup's finance-minded CTO finds one developer slightly above the cap that she configured, while another complains that Claude halted mid-task on a remote machine. Both use Claude Desktop on 3P.

Both outcomes follow from how the `inferenceMaxTokensPerWindow` token budget is enforced in Claude Desktop 20.12914.0 or later. When a user reaches the budget, Claude finishes its current answer and the steps in it, then stops before its next request to the model. Usage can therefore go over the budget.

In several cases Claude stops at once instead: in the user's other chats and sessions, in sessions over SSH or in WSL, while another message from the user is waiting, and while Claude has work running in the background. The remote developer's SSH session fell in that group. The CTO should allow for some overshoot when choosing the number.